**How do I get a list of deployment runs from the Claude API?**

Send a GET request to `/v1/deployment_runs`. This is the List Deployment Runs endpoint, and it belongs to the Claude API beta.

```
GET /v1/deployment_runs
```

The path names the collection and carries no run identifier. When you want one specific run, the beta has a separate operation called Get Deployment Run, which appends the run's ID to the same path as `/v1/deployment_runs/{deployment_run_id}`. Both operations use the GET method, so the path is what tells them apart.